Among the features of the reference custom tool loop, Anthropic's production-oriented TypeScript client for Claude Managed Agents (beta), is side-by-side handling of tool calls. When several calls are pending in a session, the loop works on them together and doesn't finish one before starting the next. The basic streaming loop differs: it awaits each tool run or approval inside its `for await` over the event stream, so it takes calls in sequence. The reference loop needs `@anthropic-ai/sdk` 1.19.0 or later.